**Paying for a subscription and still getting authentication errors**

Rafael changed jobs last month and bought Claude Pro for himself. His subscription is active, yet Claude Code fails to authenticate. His shell still exports an `ANTHROPIC_API_KEY` from his former employer, which he approved when Claude Code asked.

With both an active subscription and `ANTHROPIC_API_KEY` present, Claude Code uses the API key once it is approved. If the key belongs to a disabled or expired organization, authentication failures can follow, even though the subscription is fine. Removing the variable makes Claude Code fall back to the subscription:

```bash
unset ANTHROPIC_API_KEY
```

He then runs `/status` inside Claude Code to confirm which method is active. When a login and an API key are both configured, `/status` marks the credential that isn't in use, so the same command would have exposed the conflict at the start.